**A Zoom Phone call queue from creation to deletion**

This sequence follows one call queue through its endpoints and gives the granular OAuth scope that the Zoom plugin's granular scopes reference (anthropics/knowledge-work-plugins) lists at each stage. Unless noted, each scope is written here without its ending and is listed in two forms, one with `:admin` and one with `:master`.

1. **Creation.** Create a call queue uses `phone:write:call_queue`. Get call queue details then reads it with `phone:read:call_queue`.
2. **Numbers.** Assign numbers to a call queue uses `phone:write:call_queue_number`.
3. **Members.** Add members to a call queue uses `phone:write:call_queue_member`, and List call queue members uses `phone:read:list_call_queue_members`.
4. **Policy.** Add a policy subsetting to a call queue uses `phone:write:call_queue_policy`. Update a call queue's policy subsetting uses `phone:update:call_queue_policy`.
5. **Edits.** Update call queue details is the exception. Its only listed scope is `phone:update:call_queue:admin`, and no `:master` version appears.
6. **Removing parts.** Unassign a member and Unassign all members both use `phone:delete:call_queue_member`. Unassign a phone number and Unassign all phone numbers both use `phone:delete:call_queue_number`. Delete a CQ policy setting uses `phone:delete:call_queue_policy`.
7. **Deletion.** Delete a call queue uses `phone:delete:call_queue`.

With the `:admin` ending, the four write scopes in stages 1 to 4 read as follows:

```
phone:write:call_queue:admin
phone:write:call_queue_number:admin
phone:write:call_queue_member:admin
phone:write:call_queue_policy:admin
```